While deciding which secrets to give each component of a self-hosted Claude Managed Agents deployment, you can leave access to the model provider off the list for workers and applications. Workers run shell and file tools in your sandboxes, and applications send requests to your server. Model calls to the inference provider come from the server, so the server is the component that holds the means to authenticate them. That server-held credential is the inference credential.